**If my admin switches off scheduled tasks in Claude Code on the web, will I find out? And what if Claude creates a task without the connectors it needs?**

Claude Code 2.1.359 (January 5, 2027) improved both situations in Claude Code on the web. Scheduled task notifications gained a new case: you can also be told when a setting keeps your task from running, and an admin turning off scheduled tasks is one such setting.

The second change concerns scheduled tasks that Claude creates during a session. If one is saved without the connectors Claude wanted for it, a card often offers to add them. The card appears often, not always, so its absence doesn't prove that the task has every connector.